**Q: I'd like Claude Opus 5.5 to do the hard first turns and then a Sonnet model to finish. Is there a Sonnet that sees what Opus was thinking?**

Pick Claude Sonnet 5.6. Thinking blocks (Claude's reasoning from earlier turns) produced by Claude Opus 5.5 or Claude Opus 5 are read by Claude Sonnet 5.6, and also by Claude Fable 5.2, Mythos 5.2, Fable 5.1, Mythos 5.1, Opus 5.6, and Opus 5.5. Claude Sonnet 5.5 and Claude Haiku 5.5 can't read them. With either of those two, preserved thinking drops the Opus blocks for that request without an error, and the model answers without them. To switch, change the model ID and send the whole conversation, with the system prompt, tools, and earlier messages unchanged.